# A pairing session on a failed Test setup

Two engineers are connecting an Amazon S3 bucket for customer-owned storage in Enterprise Frontier Safeguards (EFS, in beta). **Test setup** in the Claude Console reports "Anthropic could not assume the verify role". The bucket's IAM roles don't have fixed names, and the AWS account ID, region and setup file are correct.

**Lena:** Did you run the dialog's CloudFormation command unchanged?

**Marek:** I edited `RoleDigest`.

**Lena:** Open the stack that deployed successfully. We need **Created time** from **Stack info** and `BucketName` from **Outputs**.

**Marek:** It was created this morning, when I first deployed for this bucket.

**Lena:** Then delete it. The bucket and KMS key stay behind, so delete that unused bucket too, along with any failed stack that carries the name in the dialog's command. After that, run the dialog's command with the dialog's file.

**Marek:** What if the stack had been older than my deploy?

**Lena:** `BucketName` would decide. If it named some other bucket, we would leave the stack untouched and run the dialog's command for ours. If it named ours, your deploy would have changed another bucket's stack, and we would run nothing more and contact our Anthropic account team at once.

**Marek:** And an edited bucket name?

**Lena:** We tell the account team. If both the setup and the command had been right, I would look for an AWS organization policy that refuses Anthropic. One policy can fail every check, and the setup files need no change then.

**Marek:** I've redeployed, but I closed the dialog.

**Lena:** **Test again** was in there. Go to **Storage destinations**, click **Finish setup**, then **Test setup**. If it still fails, the account team needs to hear about it.